The `root-cause-capa` time-alignment reference in Claude for Manufacturing treats an observed clock skew as a finding in itself. If the alignment check turns up a drift nobody knew about, it is worth reporting to the plant's IT independently of the investigation. The reference explains that a historian running several minutes off has been quietly corrupting every correlation anyone has drawn from it, including those drawn by hand in spreadsheets.